**Account rule for Claude Sonnet 5.5 reasoning**

The account rule ties each `thinking` block that Claude Sonnet 5.5 produces to the account that produced it, or to an account linked to that one. If any other account sends the block, it is removed before the model sees it, and the request succeeds anyway. On the Claude API and Google Cloud Vertex AI, a request with the preserved-thinking beta header gets a report of this shape, where `path` identifies the block:

```
{"type": "thinking_dropped", "reason": "organization_binding_mismatch", "path": ...}
```

Without the header, nothing reports the removal.